# Worked example: an analyst leaves and later returns

Maya is an organization owner in Claude for government. An analyst named Tom, who has the User role and a seat tier, leaves in spring and rejoins in autumn. His card's **…** menu doesn't say **Managed by your identity provider**, so Maya handles his account on the **Users** page of the organization admin portal.

**Departure.** After ending Tom's sign-in at the identity provider, Maya picks **Deactivate** from the **…** menu on his card. Tom is signed out everywhere, the account refuses sign-in, and his seat is released. She also checks whether the directory lists him and whether he could have seen an admin API key, since such a key works until it is revoked.

**His laptop.** Tom used Claude Desktop. His conversations and projects are still on that device, because deactivation doesn't remove them. To clear them, Maya follows Removing data in the Claude Desktop documentation.

**A summer announcement.** Maya wants to email the whole organization, so she selects **Copy user email addresses** at the top of the **Users** page. The page that opens shows the address of every user apart from deactivated ones, so Tom's address is absent.

**Return.** In autumn, Maya turns on **Show deactivated** under **Filters**, opens the **…** menu on Tom's card and selects **Reactivate**. He is a User again, because the role survives. His seat tier does not survive, and the seat tier governs which Claude models he can use and how much. Maya chooses one for him in the **Seat tier** dropdown.